**Can I get traces of Claude API calls from my Java service?**

*We already run an observability platform. Do I have to wrap every call in the Anthropic Java SDK by hand to see Claude requests there?*

Manual wrapping isn't needed to get request spans. The Anthropic Java SDK works with OpenTelemetry: once your application has registered an OpenTelemetry tracer provider, the SDK emits one span for every request that it sends. A span is the trace record of a single operation, here one request.

The condition is the registration, which your application performs. Those spans can then be sent on to your observability platform, and Anthropic's guide "Set up OpenTelemetry with the Anthropic SDK" describes how to do that.